**`fallback_message` signals a response the thread didn't keep**

`fallback_message` is an entry that appears in a response's `usage.iterations` when a fallback model, not the model you requested, produced the reply. Streaming clients find it in the final `message_delta` event. On a Claude API message thread (beta) using server-side fallback, the entry has a practical consequence. A thread holds one model, so the API leaves that turn unstored. The reply reaches you normally, yet its `id` is unusable as `previous_message_id`.